Two questions about a project's setup come up when it adopts `anthropic` Python SDK 1.x, whose minimum Python version is 3.10. Does anything still declare or test Python 3.9? Manifests, CI config, `tox.ini`, `noxfile.py`, `.python-version` and `Dockerfile` answer that through `requires-python`, `python_requires`, `python-version`, `py39` and `3.9`. Which pins must change? Those are the `anthropic` lines in manifests and lockfiles, together with any `httpx-aiohttp` or `httpx_aiohttp` entry. These strings are the environment signals of the upgrade from 0.x.